TAMKO Building Products set itself a goal in 2022: plant processes that largely run themselves, meaning that a process, once started, adjusts and corrects itself toward its target. CEO David Humphreys told Anthropic that the roofing manufacturer already had years of data and the discipline to use it. What it lacked, by his account, was an engine able to make sense of data that complex. In early 2024 he saw what large language models could do and concluded that they were the missing piece.